**Q: I assumed hackathon winners start coding in the first hour. Did the person who built Maieutic do that?**

No. Paula Vásquez-Henríquez, who took third place in Anthropic's Built with Opus 4.7 Claude Code hackathon, spent two days creating the design spec and the technical spec before she wrote a single line of code. Maieutic is an IDE that makes students describe a program before coding it, and she applied the same rule to herself: specify before you build. In her words, "Those two days of spec felt slow at the time, there's real pressure in a hackathon to start shipping immediately, but they were what let the rest of the week move fast."